**One list wants ports, the other doesn't**

To save typing, an operator at an architecture firm wrote `mcp.example.com` with no port in the settings file of the firm's self-hosted Claude Managed Agents server, while setting up workload authorization grants (beta) for a drawing-archive agent. An `mcp.allowed_hostnames` entry without a port allows every port on that host. That matters because anyone who can save an agent or start a session can make the server send MCP requests to any path on allowed hosts and ports. Name each port in use instead:

```yaml
mcp:
  allowed_hostnames:
    - mcp.example.com:443
```

A second check applies when the host is a new private one. If the firm controls its DNS records, the name must also be listed under `mcp.private_hostnames`, and there the port is left out: `mcp.example.com`.